A logistics team compares Claude Opus 5.5 and Claude Sonnet 5.5 for summarizing shipping-delay reports. Both models get identical requests with every setting left alone, and the team assumes that they run at the same level of effort.

They don't. Effort is a per-request level on the Claude Platform that trades cost for intelligence, and its default differs between these models. The default is `medium` on Claude Opus 5.5 and `high` on Claude Sonnet 5.5. An untouched comparison therefore sets Claude Opus 5.5 at `medium` against Claude Sonnet 5.5 at `high`.

The team should choose the effort level explicitly for each model and note it beside every result. Anthropic's cache duration measurement reported its levels this way: Claude Opus 5.5 ran at both `medium` and `high`, and Claude Sonnet 5.5 ran at `high`.